After a company switches email domains in Google Workspace, its people may sign in to Claude with SSO and find a new, empty account in place of their usual one. The cause is that Claude picks the account by the address Google passes along, and the address on an existing Claude account is fixed. Once Google sends a different address, the login goes to a different account. The value responsible is the email attribute in the Claude SAML app.